The tag `[UNCERTAIN: specific reason]` marks a line that Claude is not sure about because the student named a case without pasting it. Working from knowledge is worth far less than working from the text, so Claude is also instructed to urge a check against the actual case before anything goes into an outline, and to admit when it knows the case too poorly. Pasted text is different: holding, rule and reasoning can be extracted with confidence. This split is the confidence discipline of the case-brief skill in the law-student plugin of anthropics/claude-for-legal.